**What `/doctor` proposes for a checked-in CLAUDE.md**

The `/doctor` checkup in Claude Code proposes trims for a CLAUDE.md instruction file that is checked in to the repository. It cuts content that Claude can derive from the codebase, with directory layouts, dependency lists, and architecture overviews as examples. It keeps pitfalls, rationale, and conventions that differ from tool defaults. This is useful when a CLAUDE.md has become too large.